A `limited` environment in Claude Managed Agents (beta) is a cloud environment whose network access is shaped by three settings. With `allowed_hosts`, code in the sandbox can send any request to the hosts you list, with Go's module services as the exception. The other two are `allow_package_managers` and `allow_mcp_servers`. Neither of those contributes hosts for web search and web fetch, so enabling them does not widen what the web tools can reach.